# Questions and Answers on Zoom's `phone:read:admin` Scope

**What is it, and where is it documented?**
It is a classic OAuth scope, a named permission for a Zoom app, described as "View all users' phone information". The Classic OAuth Scopes reference in the partner-built Zoom plugin, in Anthropic's knowledge-work-plugins repository, lists it beside `phone:read` ("View your phone information"). The answers below follow that reference.

**Can it read usage charges?**
Yes, through three reports: Get call charges usage report, Get SMS/MMS charges usage report and Get fax charges usage report. Get operation logs report is a fourth report under the same scope.

**Which APIs address call quality and statistics?**
The reference lists Get call QoS, List past call metrics, List call queue analytics and List an account's inbound blocked statistics.

**Does it reach location data?**
It does. List real time location for users and List real time location for IP phones are both associated with it, as are List tracked locations, List detectable personal location users and List users permission for location sharing.

**What about emergency services?**
The scope reads emergency addresses and emergency service locations. It also includes List default emergency address users and List nomadic emergency services users.

**How much of the account's administration is visible?**
On the organizational side, it reads phone users, phone sites, directories, external contacts, and phone roles with their members. On the commercial side, it reads calling plans and billing accounts. Setting templates, blocked lists, alert settings, SMS campaigns and the account's Zoom Phone settings are covered as well.